Installing a half-built bot into a production Slack workspace is a risk that Anthropic's Slack × Claude Managed Agents quickstart advises avoiding. The alternative is a free Enterprise Grid org where the developer holds admin rights and can use fake users and channels. Getting one means joining the Slack Developer Program, clicking Provision Sandbox on the dashboard, choosing an empty or pre-loaded org, and completing setup from the emailed invite as Primary Org Owner. At least one workspace must be created, and the app is made against it. This is Developer Program → Sandboxes, which is different from the "agent quickstart".